What should go in a grant draft when last year's proposal said "over 400" students and nobody remembers where that number came from? A program coordinator faces this while the director is in meetings all day.

In the grant-rfp-writer skill of Anthropic's small-business plugin, the good example has Claude leave a marked placeholder instead of inventing a figure:

```
[NEEDS DIRECTOR] Section 2 — need the exact annual served count and the
reading advancement figure with its source. The 2024 proposal said "over
400" with no citation; this solicitation asks for documented outcomes.
```

Once the question is answered, the claim is written with the exact figure and its origin. The example's finished text says the made-up organization Riverbend served 380 students annually and that 71% advanced two grade levels in reading within twelve months, followed by "(internal pre/post assessment, 2024 program year)." Invented figures on a federal application are a legal exposure.